**`extract_relevant_clauses(doc_id, query)`**

`extract_relevant_clauses(doc_id, query)` is the final Python method in the Claude Cookbook's Summary Indexed Documents example. It sends the chosen document's full content and the query to `claude-sonnet-5-5`, instructing it to extract the most relevant clauses in their original legal language, separate them with `---`, and answer the query. The reply text, read with the guide's `get_text` helper, is split into a list, and empty pieces are dropped.

```python
response = client.messages.create(
    model="claude-sonnet-5-5",
    max_tokens=8192,
    messages=[{"role": "user", "content": prompt}],
)
clauses = re.split(r"\n\s*---\s*\n", get_text(response).strip())
return [clause.strip() for clause in clauses if clause.strip()]
```